**Dynamic workflows and token billing**

Dynamic workflows, the Claude Managed Agents beta feature that lets an agent write a program and run many agents with it, attach no price to a run itself. What gets billed is the tokens the run's agents use, at the rates of each model and in the same way as the session's other tokens. The model requests that a run makes also count toward the session's budget.